Image tools, meaning a way to crop, zoom, or run code on an image, do more for Claude Sonnet 5.5's chart reading than a higher effort level does. Effort is the main control over how much the model thinks. In testing, Claude Sonnet 5.5 with tools at `high` effort beat the same model without tools at `max` effort on chart accuracy, and it did so at a fraction of the cost.